A defense attorney completed his practice profile earlier, and it still sits in the plugin's old storage location. He fears he will have to answer every question again. The `cold-start-interview` skill in Anthropic's litigation-legal plugin (anthropics/claude-for-legal) includes a migration step. It looks for a CLAUDE.md at the old cache path:

```
~/.claude/plugins/cache/claude-for-legal/litigation-legal/*/CLAUDE.md
```

If that file is populated, meaning it has no `[PLACEHOLDER]` markers, and no profile exists at the config path, Claude is told to copy it forward to:

```
~/.claude/plugins/config/claude-for-legal/litigation-legal/CLAUDE.md
```

Claude also shows the user what was migrated. Because his old profile is complete and nothing is at the config path yet, both conditions hold, and he can see what carried over.